**Where Claude Desktop keeps provider sign-in tokens**

Claude Desktop, in a 3P deployment managed through the Enterprise Admin Console, stores the tokens from inference provider sign-ins only on the user's device. The inference provider is the service that receives the app's model requests, and users sign in to it separately from Claude. Keep one setting in mind: if the administrator allows SSH hosts, Claude Desktop can pass the token in use to those hosts.